**New to this. Someone uploaded an image, and the Inference hooks file frame says `not_applicable`. How is my server supposed to decide with no label?**

Use the rest of the frame. `not_applicable` in `sensitivity_labels.type` means Anthropic doesn't read Microsoft Purview labels from that kind of file, and images and text files are examples. Labels tell you nothing here, so your AI security server picks allow or deny from the file frame's other fields, plus the file's content if you turned on **Send file content**.

Be careful about allowing the answer automatically. A person can cause it, for instance by placing a labeled document inside a ZIP file. File checks are in beta, and Inference hooks are available only to Claude Enterprise organizations.